Deciding which supplier bills to pay this week and which to hold back depends, in one finance skill, on the available cash and on a minimum balance chosen by the person using it. For bills that can be left for later, the cost of waiting is given according to the data. Orla Finance Ai Recipes, a Claude marketplace plugin, names this skill orla-recipe-bills-due.